**Q: If Claude spots an outage at night, it opens the incident itself, correct?**

Not under the example on-call policy in anthropics/oncall-kit (examples/run1-webshop/ONCALL.md). There, an incident comes into existence only when a human declares it. In the fictional web shop, the declaration is a thread in `#checkout-oncall` that begins with `🔴 INC:`, a format that matches the `incidents` binding in STACK.md, the file produced by the kit's Discover phase. The policy allows Claude to propose that something deserves an incident, but the declaration is reserved for a person: Claude never declares one.